**Authentication history as a diagnostic tool**

Authentication history, found in the Claude Console at https://platform.claude.com/keys/workload-identity?tab=history, records recent Workload Identity Federation token exchange attempts on Claude Platform. For each attempt it shows three things: the issuer and federation rule Anthropic evaluated, the JWT claims Anthropic inspected, and the validation step that failed. It is the recommended first stop after a failed exchange, and its details usually remove the need to check the JWT by hand.